Building an Agent Skill for Claude without editing any files by hand is possible through an interactive process. Claude starts with questions about the workflow, then produces the folder structure, handles the formatting of `SKILL.md`, and bundles the needed resources. Agent Skills are folders of instructions, scripts, and resources, and the guidance for making one comes from a skill of its own, named "skill-creator".